Rehearsal scheduling for a community orchestra happens in one long chat with Claude Sonnet 4.6. Each request is largely independent, so the developer would rather spend the space on member messages than on Claude's reasoning from earlier turns.

Claude Sonnet 4.6 keeps previous thinking blocks (the reasoning from earlier assistant turns) by default on the Claude API. They count toward the context window and are billed as input tokens in later requests. The feature that changes this is thinking block clearing, which overrides a model's default.

It works in either direction. Here it removes blocks that Claude Sonnet 4.6 would keep. On a model that strips them by default, such as Claude Haiku 4.5, it can keep them instead. The first step is to check the model's default, and thinking block clearing is needed only when that default isn't the desired behavior.